# Comparing `read:org_audit` with the Compliance API read scopes

Two kinds of scope on an Enterprise Admin API key read overlapping data in Claude Enterprise: the audit scope `read:org_audit`, and the Compliance API read scopes (`read:compliance_activities`, `read:compliance_user_data`, `read:compliance_org_data`). The Compliance API scopes work only while the Compliance API is on.

| Data | With `read:org_audit` | With Compliance API scopes |
|---|---|---|
| Compliance API read endpoints | All of them | Divided among the three scopes |
| Chats, files, projects, artifacts, session transcripts | Yes, where the Compliance API is enabled | `read:compliance_user_data` |
| Plugins API `GET` endpoints | All of them | `read:compliance_org_data` |
| Connectors API `GET` endpoints (beta) | All of them | `read:compliance_org_data` |
| Who made a Security posture attestation | Yes | Both `read:compliance_user_data` and `read:compliance_org_data` |

For either route, the last row applies only where the endpoint returns that information for the organization.

Beyond the table, `read:org_audit` calls every read endpoint of Admin API user management and the IP allowlist read endpoint, which is in beta. Those two additions give it five areas of coverage in total.

Reach differs as well. A Claude Enterprise organization normally sits under a parent organization that can hold several linked organizations. For Compliance API scopes on a new key to reach all of those linked organizations, the key has to be created at admin.claude.com. A new key with `read:org_audit` reaches only the organization where it was created.